An engineering director must decide how much time to set aside for an employee who has been offered charge of one area of the Model Context Protocol (MCP). He guesses that the job is mostly approving pull requests.

The job is Maintainer, and SEP-2148, the MCP Contributor Ladder (a Final process proposal created 2026-01-15), lists much more. A Maintainer owns the area's health, including test stability and documentation currency, along with its release processes and milestone planning. The role includes timely review of escalated decisions, active participation in governance discussions and in GitHub issues and Discord, and mentoring Members and future Maintainers.

Part of the work faces outward. Maintainers represent MCP externally when appropriate and engage with their area's ecosystem and stakeholders to understand real-world usage. They also ensure that proposals reaching Core Maintainers, the final technical decision-makers, are refined, well considered and account for ecosystem-wide impact.